Environments are not limited to one per project in Claude Managed Agents. Each is a reusable configuration template for containers in Anthropic's infrastructure, and a developer can create different ones for different use cases. One might hold the package set for data visualization, while another holds the package set for web development. A session then picks the setup that suits its work through the `environment_id` that it is created with.